"Create a presentation about renewable energy" is an ordinary user message. What equips `claude-opus-5-6` for it in this Python SDK request is the pair of arguments around it:

```python
client = anthropic.Anthropic()

response = client.messages.create(
    model="claude-opus-5-6",
    max_tokens=4096,
    messages=[
        {"role": "user", "content": "Create a presentation about renewable energy"}
    ],
    tools=[{"type": "code_execution_20250825", "name": "code_execution"}],
    container={
        "skills": [{"type": "anthropic", "skill_id": "pptx", "version": "latest"}]
    },
)
```

`tools` supplies the code execution tool, whose environment Skills run in. `container` selects Anthropic's pre-built `pptx` Agent Skill at version `latest`.